**Q: How does Common Room's roi-attribution skill locate my Salesforce deals, and what happens if they aren't there?**

It starts with `commonroom_get_catalog`. That response is large, so the skill extracts only the `objectTypeId`, an id of the form `cot_…`, for three things: the Opportunity object ("CRM Opportunity records"), the Account object ("CRM Account records") and any "Opportunity Contact Role" junction. Event/Task objects, if present, are treated as meeting candidates.

When the catalog has no Opportunity object, the skill stops. The absence means that Salesforce opportunities aren't mapped in Common Room.